**Q: We already pay for SimpleLegal. I assume Anthropic's litigation-legal plugin is meant to replace it?**

No. The README for the Litigation Counsel Plugin, in anthropics/claude-for-legal, says it is "a thinking partner, not a matter management system." It names LawVu, SimpleLegal and Onit specifically and states that the plugin does not replace them. If you run one of those, litigation-legal sits alongside it as what the README calls your "structured reasoning layer." The plugin's intended user is counsel who own many matters at once, most of which are run by outside firms.